**How a Workspace gets archived**

When a Workspace needs to be archived, the beta organization API on the Claude platform has a dedicated endpoint for the job, separate from the path used to update a Workspace. The caller takes `/v1/organizations/workspaces/{workspace_id}`, appends the segment `/archive`, and sends a `POST` request. That call is named Archive Workspace, and in full it reads `POST /v1/organizations/workspaces/{workspace_id}/archive`.